**Why do the Claude docs links in my teammate's script all end in `.md`?**

*Inherited a little shell script that downloads Claude API reference pages. Every URL has a `.md` suffix. Typo or intentional?*

That suffix is intentional. The current Claude Platform documentation lives on platform.claude.com, with the English pages under `https://platform.claude.com/docs/en/`, and a docs URL that ends in `.md` returns the page as Markdown. Your teammate's script is asking for that format. For example, this command returns the release notes as Markdown:

```bash
curl https://platform.claude.com/docs/en/release-notes/overview.md
```

The same pattern applies to other pages, such as `https://platform.claude.com/docs/en/about-claude/pricing.md`. Keep the suffix whenever you want Markdown back.